# Prompt Review: A Pattern Consistency Audit Request for Claude Cowork

A designer plans a new inline filter for a search results page and wants Claude to audit existing patterns first. This was the submitted draft:

```
Find places in our product that use filters.
```

**Comment 1: State the deliverable.** The draft asks for a list and nothing more. A complete request asks for every surface using something similar (chips, segmented controls, dropdown filters, faceted sidebars), a screenshot or Figma link for each, and a verdict on which pattern to reuse and why.

**Comment 2: Ask who owns each surface.** The designer has to speak with those teams regardless, so including owners makes the audit a stakeholder list as well.

**Comment 3: Ask how each surface performed.** Engagement or conversion, where available, gives the design crit evidence in place of taste.

**Comment 4: Set the working folder.** Drag the relevant files, such as a Figma export of the design system, screenshots of known surfaces and the product sitemap, into one folder. Point Claude at it in Cowork's chat bar. Claude reads its inputs there and writes the audit to the same folder.

**Revised prompt:**

```
Before I propose a new inline-filter pattern for the search results page, find every surface in our product using something similar (chips, segmented controls, dropdown filters, faceted sidebars). For each, show a screenshot or Figma link, note which team owns it and how it performed (engagement or conversion if we have it). Tell me which pattern to reuse and why.
```

**Optional improvements.** Appending "if I should reuse one, list which other surfaces should migrate to it too" produces a consolidation plan that works as a design-system roadmap item. Adding a screenshot of the destination lets Claude consider fit alongside precedent.